Anthropic's case study on Figma, the collaborative design and development platform, argues that Claude's effect reaches beyond individual productivity: Claude also democratizes who can contribute to product development. Figma product manager Alex Mullans is quoted in support of this point: "Everyone across the organization can contribute more effectively to the design process." Figma uses Claude to power Figma Make, its product for turning descriptions or existing designs into interactive prototypes or apps.